After a hiring round, a news-summary startup can't tell who joined its Claude Console organization, who never replied, and whose invitation lapsed. One invitation also went to a mistyped address and should be deleted.

Two Claude Admin API methods in the Python SDK handle the cleanup. `client.organization.invites.list(limit=10)` lists pending, accepted, and expired invites, so the `status` on each one shows where it stands. Iteration fetches further pages automatically, which makes `limit` a page size. Once the developer has found the ID of the mistaken invite, `client.organization.invites.delete` deletes it, with that `invite_...` ID as its argument.

```python
import anthropic

client = anthropic.Anthropic()

for invite in client.organization.invites.list(limit=10):
    print(f"{invite.id}: {invite.email} ({invite.status})")

deleted_invite = client.organization.invites.delete("invite_015gWxHNr6h6TdRPZTmuCGnn")
print(f"id: {deleted_invite.id}")
```